An engineer at a bicycle-rental company has an agent on Claude Managed Agents whose saved notes about stations and repairs need consolidating. She has heard that Claude can review old sessions and rebuild those notes, and she wants to know what stands between her and a first request.

The feature is called dreams: a dream reads a memory store plus past session transcripts and produces a reorganized store. Its status on the Claude API is research preview, so the first step is to ask for access through the form at https://claude.com/form/claude-managed-agents. Dreams also use two beta headers, one for Managed Agents and one for dreaming:

```
managed-agents-2026-04-01
dreaming-2026-04-21
```

With access granted and both beta values in use, she can create a dream from the agent's memory store and its sessions.